**Finding the same query on the Wolfram|Alpha website**

Anyone wanting to view a tool query on the Wolfram|Alpha website can look at the end of the Wolfram Alpha LLM API response. In the Claude Cookbook's example from April 3, 2024, where Claude asked about the five largest countries by population, the text closed with:

```text
Wolfram|Alpha website result for "What are the 5 largest countries in the world by population?":
https://www6b3.wolframalpha.com/input?i=What+are+the+5+largest+countries+in+the+world+by+population%3F
```

Earlier in that response, the flags section also carried a `Dataset[EntityValue[...]]` expression over the five countries, introduced by the label `Wolfram Language code:`.